The founder of a two-person startup writes short, blunt messages, and generic drafts never sound like her. She wants help reaching a prospect on LinkedIn without losing her style. The XO Medtech plugin for Claude has a skill called `draft-in-my-voice` that fits. It drafts or redrafts an outreach email or a LinkedIn message for an XO Medtech contact, and it writes using one of the user's saved voice prompts. The same skill can also save a new voice prompt. If she has none stored yet, she can save one first, then ask for the LinkedIn message in that voice, and ask for a redraft if the first version misses.